`getMediaStream()` is the method of `VideoClient` in the Zoom Video SDK for Web that returns the `Stream` object, which handles media operations. It takes no arguments. The Zoom plugin's API reference, in Anthropic's knowledge-work-plugins repository, attaches a timing warning to it, describing it as "Get media stream (AFTER join!)". The method must therefore be called after the client has joined the session, not before.

```typescript
// only after the session has been joined
const stream = client.getMediaStream(); // Stream
```